# Lab exercise: choose the next request

You are writing an async tool loop for the Claude Messages API that also uses the MCP connector. An earlier async call, `crawl_site`, has just finished, so you have a late result (a result sent after the call's running, in-progress result). The user has also typed a question. Each response below has an `mcp_tool_use` block whose `id` no later block has as `tool_use_id`. That call has no result yet, and the API runs it when your next request arrives. A `server_tool_use` block follows the same rules.

**Round 1: `stop_reason` is `pause_turn`.**
Send the response back with no `user` message after it. Save the crawl result until the next response that isn't paused. The API would accept it now, but Claude might treat it as text in the other tool's output, tell the user, and wait.

**Round 2: `stop_reason` is `tool_use`, with a new call to the slow custom tool `build_index`.**
Answer every `tool_use` block in one `user` message. The first result for `build_index` can be a running result, and the late result for `crawl_site` can go in the same message. If one of the blocks is a call to the wait tool, which Claude uses to wait for running calls, don't hold it.

**Round 3: `stop_reason` is `max_tokens`.**
Leave this response out of `messages`. The same goes for any value other than the two above.

**Where does the user's question go?**
Not in any of these rounds. While a server tool call, an MCP connector call, or a run of Claude's code is unfinished, a `user` message can contain only `tool_result` blocks. Send the question once a response leaves none of them unfinished.